**Question:** Are there any reference numbers for an untuned Claude Opus 5.5 agent? I'd like something to compare mine with.

**Answer:** The Claude Cookbook latency guide (November 2, 2026) reported a baseline for Claude Opus 5.5 at medium effort with no latency levers, averaged over three runs of 154 insurance tasks. It scored 99.0% correct. Time per task was 6.1s at p50 (the median) and 11.3s at p90 (the 90th percentile), and time to the first visible token was 0.56s at p50 and 0.70s at p90. Tasks averaged 3.5 calls, 861 output tokens and $0.2512, about $0.25.

Compare with care. The tools were simulated and network time was fixed, so your own backend and network add to these waits, and latency changes with service conditions.